Three causes of a failed chat send are distinguished in the error-handling example that the partner-built Zoom plugin (anthropics/knowledge-work-plugins) gives for the Zoom Video SDK for Web. A user who is not in a session produces `IMPROPER_MEETING_STATE`. Disabled chat or missing permission produces `INSUFFICIENT_PRIVILEGES`. A bad message or receiver produces `INVALID_PARAMETERS`. The example wraps `await chatClient.sendToAll('Hello')` in `try`/`catch` and separates the cases by switching on the caught error's `type` property:

```javascript
switch (error.type) {
  case 'INSUFFICIENT_PRIVILEGES':
    // Chat disabled or no permission
    break;
}
```